**Does it matter how I phrase a two-part request to Claude?**

My app generates user messages from a template for the Claude API. Right now the output looks like "What's the weather in Paris? Also check London." Both lookups use the same weather tool. Surely Claude treats any wording the same?

**Answer:** Wording does affect how likely parallel tool calls are, that is, several tool calls in one response. Rewrite the template so the tasks are described as happening together:

```text
Instead of:
"What's the weather in Paris? Also check London."

Use:
"Check the weather in Paris and London simultaneously."
```

Targeted prompting like this increases the likelihood of parallel calls on all Claude models. Claude 4 and later models already make parallel calls by default when a request benefits from multiple tools, and the user message gives further encouragement.